# How to install `ant` and give it a credential

The Anthropic CLI (`ant`) is the shell client for the Claude API. There are three ways to install it.

**1. Install script (Linux, WSL, macOS).** This fetches the latest release and needs no sudo:

```sh
curl -fsSL https://platform.claude.com/install/ant.sh | sh
```

To upgrade, run the same command again. To pin a version, end the command with `sh -s X.Y.Z`, replacing the placeholder with the version number:

```sh
curl -fsSL https://platform.claude.com/install/ant.sh | sh -s X.Y.Z
```

**2. Homebrew (macOS).**

```sh
brew install anthropics/tap/ant
```

**3. From source.** This route requires Go 1.26.11 or later:

```sh
go install github.com/anthropics/anthropic-cli/v2/cmd/ant@latest
```

Next, provide a credential. The CLI checks its possible credential sources in a fixed order and stops at the first match:

1. `ANTHROPIC_API_KEY` or `--api-key-stdin`
2. `ANTHROPIC_AUTH_TOKEN` or `--auth-token-stdin`
3. The profile named by `--profile` or `ANTHROPIC_PROFILE`
4. Workload Identity Federation environment variables
5. Claude Models on Google Cloud (Anthropic managed) settings
6. Claude Platform on AWS settings
7. Microsoft Foundry settings (`ant` 2.6.0 or later)
8. Amazon Bedrock settings (`ant` 2.15.0 or later)
9. The active or default profile on disk

One exception changes the top of that list: from `ant` 2.17.0, passing the `--profile <name>` flag makes the request ignore `ANTHROPIC_API_KEY`, `ANTHROPIC_AUTH_TOKEN` and `ANTHROPIC_BASE_URL`.

To send requests to a different host, set the `ANTHROPIC_BASE_URL` environment variable or pass the `--base-url` flag.